**`supplier_caused`**

`supplier_caused` is a boolean-or-null investigation field in the quality register record of Anthropic's claude-for-manufacturing plugin, written by `root-cause-capa`. It is true only when the supplier-caused flag was raised; that flag is a separate handoff that `root-cause-capa` emits for `supplier-quote-request`. Until the matter has been investigated, the field is null. The supplier signal itself is not kept in the register row: it lives on the Supply Chain page.

```yaml
supplier_caused: true
```